`deploymentMode` is an enum key of Claude Desktop, read since version 4.16336.0, with the values `any`, `3p` and `1p`. It sets whether the app runs only on the organization's third-party setup, only signed in to Claude.ai, or as each person chooses at sign-in. The key can be set only in an MDM (mobile device management) profile or the local configuration file. Claude Desktop ignores it in a bootstrap server's response, it is not available in the Admin Console, and earlier versions do not read it.